Whether Claude Platform's web fetch tool will retrieve an address that seems to carry a password or API key depends on where that secret was seen. If the system prompt or a user message's text contains the same credential, this check does not block the address. If only a tool result contains it, the tool refuses. Sending the full URL in a user message lets the fetch go through. The refusal is reported with the error code `url_not_allowed`.